# Worked example: redirecting Claude while a shell command runs (TypeScript Agent SDK)

An app built on the TypeScript Agent SDK has a turn in progress, with a long shell command still running. The user decides that the integration tests can wait. The `priority` field of `SDKUserMessage` determines when the new instruction reaches Claude.

With no `priority`, or with `'next'`, Claude would read it in the same turn only after the running tool calls finish, or as the start of the next turn if this one ended first. With `'later'`, Claude Code would hold it until the turn ended and send it as a new turn. The app wants neither delay, so it sends this:

```typescript
import { randomUUID } from "node:crypto";

const message: SDKUserMessage = {
  type: "user",
  message: { role: "user", content: "Skip the integration tests and summarize what you have so far" },
  parent_tool_use_id: null,
  uuid: randomUUID(),
  priority: "now",
  origin: { kind: "human" },
};
```

Because `'now'` comes with a `uuid` and a human origin, Claude Code v2.1.286 or later moves work that can continue (shell commands, subagents, MCP tool calls) to the background, and Claude reads the instruction in the same turn. Otherwise Claude Code interrupts the turn and Claude reads the message next, which is also what `'now'` does without that origin.

Suppose that the running work had been a WebFetch or WebSearch call. Claude Code v2.1.287 or later backgrounds those too. The user message carrying that call's `tool_result` has `tool_use_result` equal to `{ detachedToolCall: true }`. The call goes on running, and Claude gets its result when it finishes. No second `tool_result` arrives for that `tool_use_id`, so an app that shows one row per tool call marks the row as moved to the background at this point.